**Confirming that an approval script ran**

After a script decides connector requests or changes blocks in Claude Enterprise, its writes can be checked in the Compliance API's Activity Feed. Use a key holding `read:org_audit` or `read:compliance_activities`, and look in the organization of the Enterprise Admin API key that made the calls to the beta Connectors API. A missing entry may simply mean the write changed nothing, since those aren't logged. Recorded writes name the key as an `api_actor`.